**Caching validation results in a hook**

Caching validation results is a performance pattern for Claude Code hooks in the advanced reference of plugin-dev's hook-development skill. The script hashes the file path with `md5sum` to name a cache file. When that file is younger than 300 seconds, its content is returned and the script exits 0. Age is measured with `stat -f%m`, falling back to `stat -c%Y`. Otherwise the hook validates and caches its result.

```bash
cache_key=$(echo -n "$file_path" | md5sum | cut -d' ' -f1)
cache_file="/tmp/hook-cache-$cache_key"

# Check cache
if [ -f "$cache_file" ]; then
  cache_age=$(($(date +%s) - $(stat -f%m "$cache_file" 2>/dev/null || stat -c%Y "$cache_file")))
  if [ "$cache_age" -lt 300 ]; then  # 5 minute cache
    cat "$cache_file"
    exit 0
  fi
fi
```